**Quiet advisor on research, quiet advisor on code: same cause?**

*Our lookup bot and our refactoring bot both run Claude Haiku 4.5 with the advisor tool. Both barely consult it. Are both misconfigured?*

Probably neither is. The advisor tool (beta, type `advisor_20260301` in the Messages API) lets a fast executor model consult a stronger advisor model mid-generation, and Claude Haiku 4.5 as executor applies the tool's default guidance conservatively. For the lookup bot, that low call rate is appropriate: research and lookup work doesn't need more. For the refactoring bot, it costs you quality, because on coding workloads an early consult is reliably worth what it costs. Leave the lookup bot alone. For the refactoring bot, Anthropic offers an alternative system prompt block for Haiku executors doing predominantly coding or write tasks.